Imagine an MCP tool that returns a 300k-character log to an agent. From May 19, 2026, Claude Managed Agents did not pass all of it to the model at once. The model got a shortened preview and a path, and the entire log sat in a sandbox file that the model could read. Any output over 100k characters (roughly 25k tokens) from MCP tools or `agent_toolset` was handled like this, by being automatically spilled to a file.